A graduate student is writing a seminar paper on how companies move AI agents from prototype to production. She quotes a claude.com article and needs to credit the right people and say where they work.

The article is "The evolution of agentic surfaces: building with Claude Managed Agents," and its authors are Gagan Bhat and Isabella He. Both are Members of Technical Staff on Anthropic's Applied AI team, a group that describes itself as working at the intersection of product, research and the customers building on Claude. Claude Managed Agents, the article's subject, is Anthropic's suite of composable APIs for building and deploying production-grade agents. Bhat and He also thank Hema Thanki, Jess Yan and Molly Vorwerck for their contributions. The student's citation should therefore list Bhat and He as the authors, with the address https://claude.com/resources/articles/building-with-claude-managed-agents.